**Q: I had a trick where I set the same header twice with different capitalisation so that the Anthropic Python SDK would send two lines. Since moving to v1, only one shows up. How do I get both values through?**

Send one header whose value joins the two with a comma. Version 1 of the Anthropic Python SDK matches header names case-insensitively when it merges headers, so two casings of one name count as the same header and no longer produce two lines. With a made-up header name:

```python
client.messages.create(..., extra_headers={"X-Example": "first,second"})
```

The merging rule covers `default_headers`, `extra_headers`, `with_options(default_headers=...)` and the `ANTHROPIC_CUSTOM_HEADERS` environment variable, so check all four for duplicate names.